**`input_examples` for format-sensitive parameters**

`input_examples` is an optional array in a Claude API tool definition that shows Claude how to use the tool. The examples are schema-validated: each must be valid according to the tool's `input_schema`. The field suits tools with complex inputs, nested objects or format-sensitive parameters. It supplements a clear `description`, which stays the priority. For a tool with a required `location` string and an optional `unit`, the field could look like this:

```json
"input_examples": [
  {"location": "San Francisco, CA", "unit": "fahrenheit"},
  {"location": "Boston, MA"}
]
```